**Create Plugin error codes with status 400 and 403**

`cmek_key_disabled`, `cmek_key_network_blocked` and `unsupported_charset` are error codes that Create Plugin (`POST /v1/organizations/plugins`) returns with HTTP status 400. A fourth code, `sandbox_egress_restricted`, arrives with HTTP status 403. Each is the value of `error.details.error_code` in the response body. The endpoint creates an organization-owned Plugin and its first version, and it is available only to Claude Enterprise organizations.